A warehouse management system in Java asks Claude to summarize shift notes. The first prototype glues a JSON string together, posts it over HTTP and picks the reply apart with hand-written parsing code, which the team would like to delete.

The Anthropic Java SDK replaces both halves with typed objects. Sending a request means building an instance of a `Params` class and handing it to the matching client method. When the response arrives, the SDK deserializes it into an instance of a Java class. For Messages, `client.messages().create(...)` accepts a `MessageCreateParams` and gives back a `Message`:

```java
AnthropicClient client = AnthropicOkHttpClient.builder()
    .fromEnv()
    .build();

MessageCreateParams params = MessageCreateParams.builder()
    .maxTokens(1024L)
    .addUserMessage("Summarize: dock 4 closed early, two pallets relabeled")
    .model(Model.CLAUDE_OPUS_5_6)
    .build();

Message message = client.messages().create(params);
```

The team's code then works with `message` as a Java object.